**Q: I just started with Claude Code and I pay for a Claude subscription. How do I make sure my work counts against that and I don't get a surprise bill? Once in a while I do need a particular API key.**

Leave the `ANTHROPIC_API_KEY` environment variable unset. Claude Code prefers a key in that variable over your subscription, so keeping it empty is what ensures you use the subscription's included usage and avoid unexpected API charges. For the occasional job that needs a specific key, set it temporarily, only when you need it. On macOS or Linux, this lasts for the current terminal session:

```bash
export ANTHROPIC_API_KEY='your-api-key-here'
```

While the key is set, usage is charged to that key's API account at pay-as-you-go rates.